An architect comparing coding agents for unattended work wants to know what criteria a large company actually applied, and whether he will have to build a front end for it.

Anthropic's case study on Spotify reports that Spotify selected Claude Code because it proved easy to prompt, effective at navigating codebases and straightforward to integrate with existing infrastructure.

On the front-end question, Spotify's focus was automated background coding over interactive development, which eliminated the need for custom user interfaces. Customization came through Claude Code's hooks system, which enabled deterministic actions before and after the agent ran and fitted them into Spotify's existing workflows.

Spotify did not work it out alone. Its engineering team collaborated with Anthropic's Applied AI team throughout the process to ensure best practices.